**`memory_store` on self-hosted sessions and deployments**

`memory_store` stands alone as the resource type that a `self_hosted` environment in Claude Managed Agents (beta) will take. The rule binds sessions and deployments alike, so `file` and `github_repository` are rejected for both. How the store gets attached matters for deployments: the Console's deployment form offers no memory stores when the target is self-hosted, which leaves the API or an SDK. Self-hosted sessions on Claude Platform on AWS and Claude Models on Google Cloud (Anthropic managed) are an exception and cannot use memory stores.